Tomás, a marketing analyst, asked Claude to clean up a folder of exported reports. One shell command never ran, and no prompt appeared for him to allow it. He was in the Claude tab in **Manual** mode and had expected that any doubtful step would come to him for a decision.

His company runs Claude Desktop 19.28495.1 or later through an LLM gateway. On that setup, a Claude tab session in **Manual** mode asks the model provider behind the gateway to review shell commands. When the review flags a command, the command doesn't run, and nobody is asked to approve it, so no approval prompt appears for Tomás to override the flag with. A command that gets no verdict from the provider is treated differently and usually runs. Code sessions in **Manual** mode don't request this review of shell commands.